**I'm new to all this. Should an AI agent have the same freedom to deploy to dev, staging and production?**

Anthropic's AI-native SDLC playbook (August 2026) says to tier the agent's autonomy by environment. In development, the agent deploys freely. Production is the strictest tier: the agent prepares the release, the release manager authorizes it, and a hook enforces the production gate. A hook here is a script that runs before Claude acts and can allow the action, ask for approval, or block it. For staging, the playbook says only that it "sits somewhere in the middle" of those two. This tiering is one step of the playbook's CI/CD integration and deployment play in Stage 5: Deploy.